Claude for PowerPoint lets a user refine a presentation without leaving PowerPoint. The user works through Claude's built-in chat interface, typing requests in plain language. From that chat, Claude can add new slides to a deck, edit individual sections and elements on an existing slide, and transform text-heavy slides into native PowerPoint visuals and charts.